**I set `disableReceiver: true` in Zoom Rivet because I only need API calls, and now OAuth doesn't work. Did turning off the receiver cause that?**

Yes. According to the Rivet troubleshooting guide in the partner-built Zoom plugin of Anthropic's knowledge-work-plugins repository, this setting disables OAuth flow behavior:

```
disableReceiver: true
```

The guide describes the situation as "API-only mode confusion", and its symptom is that OAuth expectations fail when the receiver is disabled. The failure is therefore explained by the option itself. If you need OAuth together with API-only behavior, the guide directs you to a receiver-compatible configuration, with webhook verification relaxed as documented.